Someone building a smart-home voice controller marked one block in `messages` for reuse. The request also contains definitions for the light, thermostat and lock tools, plus a system prompt. Her to-do list has an item to mark those separately, because she assumes only the tagged block gets saved.

That item is unnecessary. Prompt caching in the Messages API covers the full prefix of a request, not one isolated block. The prefix is built in a fixed order: `tools` first, then `system`, then `messages`. It runs up to and including the block designated with `cache_control`. Because her marked block sits in `messages`, the tool definitions, the system prompt and the earlier messages all fall inside the cached prefix. Content that comes after the marked block is outside it. Had she designated a block in `system` instead, the prefix would hold the tools and the system content through that block.